A dashboard that shows "requests remaining out of requests allowed" needs one edit when its OpenAI SDK client moves to the Claude API. The remaining count still arrives in `x-ratelimit-remaining-requests`, which Anthropic's OpenAI SDK compatibility layer fully supports. The allowed count changes name: the layer omits `x-ratelimit-limit-requests`, and the header to read for the request limit is `x-ratelimit-requests`.